**Q: Tried screen reader mode in Claude Code, now I want the normal interface back. Steps?**

Reverse the method that turned it on:

- **Flag:** start Claude Code without `--ax-screen-reader`.
- **Environment variable:** unset `CLAUDE_AX_SCREEN_READER`.
- **Setting:** change `axScreenReader` to `false` in your user settings file.

The startup line ends in `flag`, `env`, or `settings`, as in `[Screen Reader Mode: on via env]`, so it tells you which one to undo.

To leave the setting at `true` but keep the mode off in one shell, set the variable to `0`, which overrides the setting. In Bash or Zsh:

```bash
export CLAUDE_AX_SCREEN_READER=0
```